The monday.com plugin, according to its Claude marketplace listing, brings a user's monday.com work into Claude Cowork conversations. The listing names four things a user can then do: manage tasks, surface project status, collaborate on docs with live data, and build forms. Its wording for the overall aim is "Bring your monday.com work into every Cowork conversation."